**Which TypeScript SDK release brought inline tool definitions and the 5-5 models**

Inline tool definitions and Model Context Protocol (MCP) tool-list pinning (beta) reached the Anthropic TypeScript SDK on 2026-09-22, in release 0.128.0. That same release was the one that introduced support for the model `claude-opus-5-5`. The Sonnet model with the matching version suffix was not part of it: six days later, on 2026-09-28, release 0.129.0 added `claude-sonnet-5-5`.